# Decision guide: where to fix missing group attribution in the Claude apps gateway

Group cost totals in the Claude apps gateway depend on three parties agreeing. Claude Code names a group through its `attributionProject` setting, the identity provider (IdP) sends the developer's groups, and the gateway logs the match as `billing_group` on a `spend.metered` event. When `billing_group` is missing, these questions show which system to change.

**Does the event say `billing_group_ignored: true`?** Then the request asked for a group that the IdP didn't send. Call the admin API's `GET /v1/organizations/spend_limits/effective` endpoint, optionally with `user_ids[]` set to the developer's OIDC `sub`, and read the `groups` array on their row. Put it beside their `attributionProject` value. Note that `user_ids[]=` travels in the query string, so a fronting proxy or load balancer captures it in access logs.

- If the group appears under a different spelling or letter case, change `attributionProject` to match what the IdP sends.
- If the group isn't there and the IdP is Microsoft Entra ID, count the developer's memberships. Above 200 groups, Entra omits groups for that developer. The change belongs in Entra: have it send fewer groups, and keep the ones that your settings name.

**Is `billing_group_ignored` absent, and does the developer use Claude Desktop's Code tab?** Check the conditions for applying a gateway policy's `code` settings in the Code tab. Those conditions have to be met before a setting under the policy's `code` key brings the tab into a group's total.

**Is the field absent for any Claude Code user?** Look at their `attributionProject` setting, their version (v2.1.327 or later), folder trust and sign-in time.